**Programmatic tool calling and input examples: status in the Go SDK**

Programmatic tool calling and tool input examples are both non-beta in the Anthropic Go SDK. The first is configured through `AllowedCallers`, a `[]string` naming who may call the tool. The second uses `InputExamples`, a `[]map[string]any` of sample inputs. Each is an ordinary field on `anthropic.ToolParam`, so Claude API requests that use them need neither the beta namespace nor a beta header.

```go
AllowedCallers: []string{"code_execution_20260120"},
InputExamples:  []map[string]any{{"order_id": "A-1001"}},
```